# Before and After: Marking a Shared System Prompt for Caching in the Claude API

Consider a product-description generator that calls the Claude API many times with the same long style guide and the same tool definitions. Only the product details in `messages` differ from call to call. This is the standard case for caching a large shared system prompt.

**Before.** The style guide is sent as a text block with no caching marker:

```json
"system": [
  {"type": "text", "text": "<large shared prompt>"}
]
```

**After.** The block gains one field:

```json
"system": [
  {"type": "text", "text": "<large shared prompt>", "cache_control": {"type": "ephemeral"}}
]
```

**What the new field does.** Adding `"cache_control": {"type": "ephemeral"}` to a content block sets a breakpoint, the point up to which the prompt is cached. The marker works on system text blocks, as here, and also on content blocks inside messages.

**Which block to mark.** `system` is written as an array of text blocks, and the marker belongs on the last of them. If the style guide were split across three blocks, the third would carry it.

**What happens to the tools.** They are covered by the same marker. The Claude API renders a request as `tools`, then `system`, then `messages`, and caching matches on that rendered order. The tool definitions therefore lie in front of the marked block, inside the cached prefix, and tools and system are cached as one unit.

**What stays outside.** The product details render last, in `messages`, after the breakpoint, so changing them leaves the cached prefix untouched.